Two people can sign in to the same self-hosted Claude Managed Agents server and have very different sets of files within reach. One gets to everything, and the other gets only to what they uploaded and to files that belong to sessions they're able to read. The difference comes from the role. In the preview Files API, the wide reach goes to administrators and to the server API key, and the narrow reach goes to anyone holding the `developer` or `user` role.